**Q: How many skills come with the Finance plugin for Claude, and what are they called?**

Eight skills are included in the Finance plugin for Claude:

1. `audit-support`
2. `close-management`
3. `financial-statements`
4. `journal-entry`
5. `journal-entry-prep`
6. `reconciliation`
7. `sox-testing`
8. `variance-analysis`

Two of them, `journal-entry` and `journal-entry-prep`, prepare journal entries with proper debits and credits. Another two, `audit-support` and `sox-testing`, deal with SOX (Sarbanes-Oxley) 404 work. The other four cover managing the month-end close, generating financial statements, reconciling accounts and decomposing variances into drivers.